Three kinds of output come out of a month-end close in Anthropic's Small Business plugin: a recap in chat, the packet files, and a single HTML page showing the merged close. The page is described as "additive to the chat recap and the packet files, never instead of them," and it uses the house style defined in `../../shared/artifact-style.md`. The skill that sets this requirement is close-month.